**Q: If every chunk I send to voyage-context-3 is only about 500 tokens, I'm nowhere near any limit, correct?**

That depends on how many chunks you send, because the limit counts the total tokens across all inputs. For Voyage AI's contextualized chunk embedding models, `voyage-context-4` and the previous-generation `voyage-context-3`, that total can't exceed 32,000 tokens unless auto chunking is on. At 500 tokens each, 64 chunks use the whole allowance, and a 65th goes over.

Setting `enable_auto_chunking` to `true` raises the limit to 120,000 tokens. That larger number is the one listed as the context length for both models, and it applies only under that setting. Both models are called with `contextualized_embed()` rather than `embed()`.